**Q: I've heard that "write-only" arguments on the Anthropic Terraform provider's telemetry destination resource stay out of the state file. True? Any catches?**

A: True. Write-only arguments on `anthropic_telemetry_destination`, such as `headers_wo`, are never stored in Terraform state and never shown in plan output.

There are two catches. First, setting a write-only argument needs Terraform 1.11 or later. Second, Terraform cannot see when a write-only value changes, so editing the value alone doesn't send it. To send a new value, also change the argument's `_wo_version` companion. For `headers_wo`, the companion is `headers_wo_version`.